On his first morning at a logistics startup, a contract tester asks Claude to show the hand-executed test sessions for the next release. He hasn't said which TestDino project he means, and he doesn't know its identifier.

The testdino-manual-runs skill, part of the TestDino plugin, handles this at the first step of its preferred flow: if the `projectId` is not known, Claude should begin by calling the TestDino `health` tool. According to the TestDino README, `health` should return the user's identity, the connector scope and the `projectId` values usable in follow-up prompts. The README suggests this prompt for checking access:

```text
Use the TestDino connector. Call health and tell me which projects I have access to.
```

The step is conditional. Once the `projectId` is known, the flow continues with `list_manual_runs` to find the runs he wanted.